The `previous_*` fields of the Claude Compliance API's `claude_code_review_config_updated` activity hold an organization's Claude Code Review settings from before the change. `previous_enabled` and `previous_show_tips` are absent when no configuration existed before the update. `previous_environment_id`, `previous_model`, `previous_per_review_limit_usd`, `previous_review_level` and `previous_verification_enabled` are absent in that case too, and also when the setting had no value. `previous_repo_monthly_limit_usd_cents` is absent when no default monthly limit was set.